**`tool_use` block without `content_block_stop`**

When streaming from the Claude API with a strict tool (`strict: true`), a `tool_use` block that gets no `content_block_stop` event represents a call that ended unfinished. Its input is cut short, and it is the final block, since nothing comes after it. Such a stream closes in one of three ways: `stop_reason: "schema_enforcement_failed"`, an early stop such as `max_tokens`, or an `error` event. The calls in that response should not be run.